A cloud architect at a retailer routes his staff's Claude traffic through a gateway that his team operates. The company uses Amazon Bedrock, and he wants the gateway to send requests to Bedrock's Mantle endpoint. He assumed he would have to write a small proxy of his own to sit between the two.

The Claude apps gateway supports that endpoint directly. An upstream provider is the service that the gateway forwards requests to, and Claude Code 2.1.283 (September 25, 2026) added one named `mantle` for Amazon Bedrock's Mantle endpoint.

He confirms that the gateway runs a version that includes the 2.1.283 addition, then chooses `mantle` as the upstream provider. The home-made proxy can stay unwritten.